Priya set up keyless sign-in in the Claude Console for her game studio's security scans, accepted the form's defaults, and found that pull requests were refused. She also has four other repositories to add and hopes to cover them all at once.

Both questions come down to the workload identity federation rule that the Claude Security Plugin's GitHub Action signs in with. **Allowed events** defaults to **Only push**, which refuses pull requests, so it must be set to **Any event**.

As for the other repositories, the plugin's CI guide says to make one rule for each. Every rule takes these values:

- **GitHub organization:** the owner.
- **Organization numeric ID:** `<owner-id>`, the first number printed by `gh api repos/OWNER/REPO --jq '.owner.id, .id'`.
- **Repository:** the name alone. The guide warns never to leave it blank, because that matches every repository of the owner.
- **Branch / ref:** empty.